A travel-planning chatbot lets users upload an itinerary PDF and ask Claude about it. The developer gave each upload a one-day lifetime. Users who come back to an old chat two days later now hit an error, although the same chat worked before.

The cause is file expiry in Claude Platform's Files API. The upload set `expires_in_seconds: 86400`, and the app still sends a document block carrying that `file_id`. A Messages API request that references an expired file fails.

The upload response includes `expires_at`, the time of expiry. The app can save it with the file ID and check it before building a request. Once the time has passed, the app uploads the itinerary again and uses the new ID, since an expiry can't be changed after upload. For future uploads, the developer can choose up to 7,776,000 seconds (90 days) or set no expiry.